Before digging deeply into a broken Zoom Phone integration, a developer can work through seven quick steps. Six of them are confirmations, covering product prerequisites, the app and its OAuth setup, the integration surface, event/data correlation, migration posture and security controls. The last is a fast decision tree. These steps make up the Zoom Phone 5-Minute Preflight Runbook, found at `partner-built/zoom-plugin/skills/phone/RUNBOOK.md` in the anthropics/knowledge-work-plugins repository on GitHub, where it belongs to the phone skill of the partner-built Zoom plugin for Claude.